Three things disqualify a Canva design from being shown to the owner: Canva's default landscape, gray rectangles and lorem-ipsum text. Catching them requires looking at the rendered design, because a successful autofill job does not prove that real assets are in place. After the job succeeds, Claude is told to export every design to a permanent PNG through `POST /exports` or the `export-design` MCP tool, inspect each one, and hold it back until it passes. This visual verification rule is part of social-content-engine, a skill in Anthropic's small-business plugin.